Finding current information, news articles or research papers and then reading the pages is a job that the TinyFish plugin in the Claude marketplace offers for free. According to the plugin's listing, its search and page reading beat built-in search and fetch on both speed and token efficiency. The component that serves as this default search and reading tool is tinyfish-research.